**Expiry of recurring session-scoped tasks in Claude Code**

A recurring session-scoped scheduled task, such as a fixed-interval `/loop`, expires 30 days after you create it. At that point, if the Claude Code session is still running, the task runs one last time and then deletes itself. To keep the work going, cancel the task and recreate it before it expires, or move it to cloud scheduled tasks or Desktop scheduled tasks. Tasks created on versions before v2.1.330 have a 7-day limit instead of 30 days.